**Q: Quick overview wanted: which Java SDK methods take a Claude batch job from start to finish?**

Three, all under `client.messages().batches()`, cover the normal life of a Message Batches API job:

1. `create(...)` submits the batch and gives you a `MessageBatch`.
2. `retrieve(batch.id())` fetches the batch's current state, which you repeat until it has ended.
3. `resultsStreaming(batch.id())` reads the results.

Note the split between the last two: `retrieve` tells you where the batch stands, through `processingStatus()` and `requestCounts()`, and the model's replies come from `resultsStreaming`. Both take the batch ID, so keep the value of `batch.id()` after creating the batch.